**Q: I'm seeing error 1003 from the Zoom Video SDK on Linux. Codes in the 1000s are about authentication, aren't they?**

They are. The `ZoomVideoSDKErrors` enum, as listed in the Linux API reference of the Zoom plugin for Claude (`anthropics/knowledge-work-plugins`), groups authentication errors in the 1000+ range. Code 1003 is `ZoomVideoSDKErrors_Auth_Wrong_Key_or_Secret`. It is distinct from 1002, which names an empty key or secret. The group has five values, starting with `Auth_Error` at 1001 and ending with `Auth_DoesNot_Support_SDK` at 1004 and `Auth_Disable_SDK` at 1005.

```cpp
// Auth errors (1000+)
ZoomVideoSDKErrors_Auth_Error = 1001,
ZoomVideoSDKErrors_Auth_Empty_Key_or_Secret = 1002,
ZoomVideoSDKErrors_Auth_Wrong_Key_or_Secret = 1003,
ZoomVideoSDKErrors_Auth_DoesNot_Support_SDK = 1004,
ZoomVideoSDKErrors_Auth_Disable_SDK = 1005,
```